To find the last version of a Claude Code managed-settings profile that was live before the profile was deleted, read `previous_version` on the Claude Compliance API record of the deletion. The other number on that record, `current_version`, is the version that the deletion itself recorded. The profile is identified by its `cmsp_...` tagged ID in `profile_id`. All three fields come with the activity type `org_claude_code_managed_settings_profile_deleted`.